The Common Room signals guide, a reference file for the account-research skill of the Common Room plugin, opens its list of interpretation principles with "Recency matters most." It explains that a signal from yesterday far outweighs one from 6 months ago. From this follows a standing instruction for anyone interpreting an account's activity: "Always note timestamps."